Auto mode is a Claude Code permission mode in which a classifier reviews actions before they run. It reduces how often Claude Code stops to ask for permission while leaving safety checks in place. In a dev container, it is the alternative to consider before reaching for `--dangerously-skip-permissions`, a flag that skips permission prompts and removes your opportunity to review tool calls ahead of execution.